A `view` of `/memories` through the Claude API memory tool (Claude 4 and later models) is a request for a directory listing, which the application supplies as `tool_result` content. An example of that content:

```text
"Here're the files and directories up to 2 levels deep in /memories, excluding hidden items and node_modules:\n4.0K\t/memories\n1.5K\t/memories/customer_service_guidelines.xml\n2.0K\t/memories/refund_policies.xml"
```

After the header, the `/memories` directory itself appears first at 4.0K. Its two files follow, each preceded by a size and a tab.